**The Anthropic provider errors on my federation resources. My habit is `terraform state rm` and move on. Fine here?**

Don't do that here. With the beta `anthropics/anthropic` provider on the Claude API, a login or federation profile that lacks `org:admin` can't see service account or federation resources, so Terraform stops and leaves them in state. That error is no evidence that they are gone.

Fix the credential instead. Give the provider block that manages those resources one with the `org:admin` scope, for example the profile from this login, which works only for an organization admin:

```bash
ant auth login --profile admin --scope org:admin --base-url https://api.anthropic.com
```

Then plan again. If any of the resources really are gone, the plan proposes to create them.